Six kinds of Google Tag Manager work are matched to six skills in one Claude marketplace plugin. Auditing a container falls to gtm-container-audit, checking conversion tags to gtm-conversion-tags-check, and checking consent mode to gtm-consent-mode-check. Building a tag goes to gtm-tag-build, reviewing a publish with rollback to gtm-publish-review, and removing unused tags, triggers and variables to gtm-cleanup. The plugin that bundles them is Google Tag Manager Skills by PaidSync.ai.